**Exercise with solution: three documents, three user messages (Go)**

*Task.* A research assistant written in Go must ask Claude about three inputs: a PDF report held in memory as `reportBytes` (a `[]byte`), a PDF paper published at the address in `paperURL`, and meeting notes in the string `notes`. Using the Anthropic Go SDK, build one user message for each input, so that the document and the question about it travel together.

*Hints.* All three cases use the same function, since `anthropic.NewDocumentBlock` is generic over the source type, meaning the struct that supplies the document's content. Only one input needs to be transformed before it is passed in.

*Solution.*

```go
encoded := base64.StdEncoding.EncodeToString(reportBytes)

reportMsg := anthropic.NewUserMessage(
    anthropic.NewDocumentBlock(anthropic.Base64PDFSourceParam{Data: encoded}),
    anthropic.NewTextBlock("What does this report recommend?"),
)

paperMsg := anthropic.NewUserMessage(
    anthropic.NewDocumentBlock(anthropic.URLPDFSourceParam{URL: paperURL}),
    anthropic.NewTextBlock("Explain the method in this paper"),
)

notesMsg := anthropic.NewUserMessage(
    anthropic.NewDocumentBlock(anthropic.PlainTextSourceParam{Data: notes}),
    anthropic.NewTextBlock("List the decisions in these notes"),
)
```

*Discussion.* The report is the input that needs preparation. `Base64PDFSourceParam.Data` holds base64 text, never the PDF's raw bytes, so the first line encodes them with the standard `base64` package. `PlainTextSourceParam` also has a field called `Data`, but it takes the plain text itself. The paper is identified by `URL` alone.

Each message has the same layout: a document block, followed by a text block with the question, both passed to a single `anthropic.NewUserMessage` call.